### Writing a null budget in typed SDKs

*Our services are in Go and PHP, with some Java, C# and Rust. The JSON for clearing a Managed Agents deployment's spend cap is `"budget": null`, but how does each SDK express it?*

Each language has its own form for clearing the budget on a Claude Managed Agents (beta) deployment:

| Language | Syntax |
| --- | --- |
| Go | `Budget: param.NullStruct[anthropic.BetaManagedAgentsBudgetLimitParam]()` |
| PHP | `requestOptions: ['extraBodyParams' => ['budget' => null]]` |
| Java | `.budget(Optional.empty())` |
| C# | `Budget = null` |
| Rust | `.budget(Nullable::Null)` |

PHP is the odd one: the null goes through `extraBodyParams` inside `requestOptions`. A deployment cleared this way can receive a new budget later, and changes to a deployment's budget apply to sessions started afterward. Removing the budget from a session, by contrast, is one-way.